For an Anthropic program such as the Cyber Verification Program to take effect where you run Claude in the cloud, check several things separately. Is the organization approved for that specific program? Does the program have access levels, and are they turned on for this account? Does the platform offer the program at all? Proving that you administer the cloud account answers none of these questions. That proof produces a linked cloud account, which is not an approval.